# Code review: moving a Python agent from Claude Opus 4.5 to Claude Opus 5.6

The pull request changes the Messages API model ID to `claude-opus-5-6` and leaves this list of beta headers in place:

```text
interleaved-thinking-2025-05-14
effort-2025-11-24
fine-grained-tool-streaming-2025-05-14
```

**Comment 1: delete the first two headers.** Code arriving from Claude Opus 4.5 should drop both `interleaved-thinking-2025-05-14` and `effort-2025-11-24`. Our other service, still on Claude Opus 4.1, will also drop the interleaved thinking header when it migrates, along with `token-efficient-tools-2025-02-19` and `output-128k-2025-02-19`.

**Comment 2: replace the third header.** Fine-grained streaming becomes a per-tool setting. Remove `fine-grained-tool-streaming-2025-05-14` and put `eager_input_streaming: true` on each user-defined tool that needs it.

**Comment 3: check which method sends the request.** With those three headers gone, this request uses no beta feature, so it belongs on the SDK's standard Messages method.

**Comment 4: add a refusal check.** The safety classifiers of Claude Opus 5.6 can decline a request, and nothing here looks for that. Please add:

```python
response = client.messages.create(...)

if response.stop_reason == "refusal":
    # Handle refusal appropriately
    pass
```

Inside that branch, log the refusal category, which the response provides in `stop_details.category`.

**Comment 5 (optional): try a task budget.** A task budget tells the model how many tokens it has for a whole agentic loop, which suits this agent. The feature is in beta and requires the `task-budgets-2026-03-13` header. A request that adopts it uses a beta feature again, so comment 3 would no longer describe that request.